workiom-vibe-apps is a component of the Workiom plugin in the Claude marketplace. It generates what Workiom calls "vibe apps": self-contained static web apps, made of one page or several along with any assets they need. A generated app runs inside a Workiom tenant at an address of the following form, where {tenant} and {appId} are placeholders:

```
{tenant}.workiom.com/vibe/{appId}/
```